**The `get_temperature` tool in Python**

`get_temperature` shows the Python pattern for a custom tool in the Claude Agent SDK. It imports `tool` and `create_sdk_mcp_server`, decorates an async handler with a name, a description and an `Annotated` dict schema, returns a `content` array, and is wrapped in an in-process MCP server. The HTTP request uses httpx, installed with `uv add httpx` or `pip install httpx`.

```python
from typing import Annotated, Any
import httpx
from claude_agent_sdk import tool, create_sdk_mcp_server

@tool(
    "get_temperature",
    "Get the current temperature at a location",
    {
        "latitude": Annotated[float, "Latitude coordinate"],
        "longitude": Annotated[float, "Longitude coordinate"],
    },
)
async def get_temperature(args: dict[str, Any]) -> dict[str, Any]:
    async with httpx.AsyncClient() as client:
        response = await client.get(
            "https://api.open-meteo.com/v1/forecast",
            params={
                "latitude": args["latitude"],
                "longitude": args["longitude"],
                "current": "temperature_2m",
                "temperature_unit": "fahrenheit",
            },
        )
        data = response.json()
    return {
        "content": [
            {"type": "text", "text": f"Temperature: {data['current']['temperature_2m']}°F"}
        ]
    }

weather_server = create_sdk_mcp_server(
    name="weather", version="1.0.0", tools=[get_temperature]
)
```